Product descriptions from an online furniture shop's catalogue job came back in a stiff tone that nobody asked for. The developer suspects the helper agents that the main agent invented for the job, and wants to see their standing instructions.

The job ran on Claude Managed Agents (beta) as a dynamic workflow, a plan that the agent writes itself and that can define agents of its own. Each such agent works in a thread, a context-isolated event stream with its own history. For an agent that the workflow defined, the system prompt that the workflow gave it is readable in the `system` field on that thread's `agent`.

The developer reads `system` on the threads that wrote the descriptions and looks for wording about tone. This costs no paid turn, and it works even though the API never returns the workflow itself.